Loading fewer tool definitions, spreading out the cost of the ones still loaded, and dropping outdated tool results are three goals that one long-running Claude Platform agent can pursue at the same time. The first is handled by tool search, the second by prompt caching, and the third by context editing. Programmatic tool calling, which collapses a chain of tool calls into one script, can be used alongside them too, since every approach addresses a different piece of the context problem.